**How to get started with computer use in Claude Cowork and Claude Code**

Computer use lets Claude point, click, and navigate your screen to complete tasks. These steps follow Anthropic's setup guidance.

1. Check your plan. The capability is in research preview for Claude Pro, Claude Max, and Claude Ultra subscribers. On Team and Enterprise plans, computer use in Claude Code is in beta.
2. Check your operating system. Both macOS and Windows are supported.
3. Enable computer use in the desktop app settings.
4. Make sure the desktop app is awake and running.
5. Choose your first tasks with care. Anthropic recommends beginning with apps you trust and not working with sensitive data.

The last step reflects Anthropic's own view of the feature. The company describes computer use as still early compared to Claude's ability to code or interact with text. It says that Claude can make mistakes and that threats are constantly evolving while it continues to improve its safeguards. For this reason, some apps are off-limits by default.

Anthropic's announcement ended its instructions with one more suggestion: pair the desktop app with the mobile app and try handing off a task from the phone. The phone feature it promoted was Dispatch, which let users assign Claude tasks from a phone. An update dated December 11, 2026 says that Dispatch in Claude Cowork is retired, and that Claude Cowork can now run in the cloud, so tasks can be started and checked from web, desktop, or mobile.